A client of a law school clinic should never see the internal note marking a letter as an AI-assisted draft. Anthropic's legal-clinic plugin (anthropics/claude-for-legal) treats its appearance in the client-facing copy as a failure of the `client-letter` skill. The note is addressed to the student, so it belongs outside the letter: above the rendered template, or in a header that the student removes before sending. Its text is `[AI-ASSISTED DRAFT — requires review per plugin config supervision step]`.